**Why Claude may stop asking after Microsoft 365 settings are saved**

Claude may stop asking before using certain Microsoft 365 write tools if members had previously chosen "Always allow" for them, since those earlier choices can become active. Unblocked write tools also turn on at the same moment. Anthropic's changelog notice on the Microsoft 365 connector names the trigger for both effects: saving the write tool settings in Connectors, an action that applies immediately.